Three or four executives each get a biography of 300-400 words in an initiation report. The bios share a 6-12 page part of the report with a description of the company, its history and milestones, detail on its products or services, and its competitive landscape. That part is the Company Overview, whose contents are prescribed by the Quality Control Checklist for Initiation Reports in the initiating-coverage skill of Anthropic's anthropics/financial-services GitHub repository.